Follow-up DeepResearch Bench II runs on November 6 and 7, 2026, rechecked a result from November 3, when pre-release Claude Fable 5.2 at `high` effort trailed Claude Opus 5.5 at `medium` by 1.9 points on 44 research tasks. In one set the search tool cut queries longer than 120 characters; in the other it refused them. Over the 43 tasks scored in both sets, Fable 5.2 trailed by 0.9 points with cutting and by 1.9 points (95% interval 0.0 to 3.7) with refusal. The 1.0-point difference was not a measurable change.